**Q: Our admin screen has a "load more" button for message batches. Can the Anthropic TypeScript SDK fetch the next chunk only when asked?**

Yes, paginate manually. Awaiting a list call gives you one page of results from the Claude API. Its items are in `page.data`, `page.hasNextPage()` tells you whether more exist, and `page.getNextPage()` fetches the following page.

```typescript
let page = await client.messages.batches.list({ limit: 20 });
console.log(page.data);

// When the user asks for more:
if (page.hasNextPage()) {
  page = await page.getNextPage();
  console.log(page.data);
}
```

To go through every remaining page by hand, turn the condition into a loop: `while (page.hasNextPage()) { page = await page.getNextPage(); }`. When you want all items without managing pages, iterate the list call with `for await ... of`.